**Who can supply `icons` and `websiteUrl` under SEP-973**

The `icons` and `websiteUrl` metadata from SEP-973, a Model Context Protocol (MCP) proposal created on 2025-07-15, is not limited to one side of a connection. Both servers and clients can use it, for all implementations. The optional `icons` list identifies an implementation visually, and the optional `websiteUrl` points to its website. The proposal did expect the first use to be for server-provided implementations.